**A newcomer's walk through the Connect workload wizard for Google Cloud**

Maya has to give an App Engine application access to the Claude API through Workload Identity Federation (WIF), the feature that accepts a Google-signed identity token in exchange for a short-lived access token. She opens `platform.claude.com/keys/workload-identity` in the Claude Console, clicks **Connect workload** and picks the **Google Cloud** tile. The wizard covers three tasks: registering the issuer, creating an Anthropic service account and creating a federation rule. A colleague who prefers the Admin API would send the very same values.

She looks for an issuer specific to App Engine and needs none. `https://accounts.google.com` serves App Engine, Cloud Run, Compute Engine, Cloud Functions and GKE with Workload Identity, and it is the rule that singles out her workload.

Her draft rule matches only the service account's `email`. She adds `sub` after learning that a deleted account's address can be given to a newly created account, whereas the numeric unique ID in `sub` is never reused by Google. The result follows Anthropic's example:

```json
{
  "name": "gcp-inference-worker",
  "issuer_id": "fdis_...",
  "match": {
    "audience": "https://api.anthropic.com",
    "claims": {
      "sub": "104892101234567890123",
      "email": "inference-worker@my-project.iam.gserviceaccount.com"
    }
  },
  "target": {
    "type": "service_account",
    "service_account_id": "svac_..."
  },
  "workspace_id": "wrkspc_...",
  "oauth_scope": "workspace:developer",
  "token_lifetime_seconds": 600
}
```

Two service accounts appear in the rule. The `claims` describe the Google one, and `target` points at the Anthropic one through its `svac_...` ID. `issuer_id` links to the registered issuer and `workspace_id` names the workspace. The example grants the scope `workspace:developer` with a token lifetime of 600 seconds.